# Design note: why Claude Tag access follows the channel

In Slack channels, Claude Tag has an agent identity. An admin provisions service accounts for Claude, and Claude acts under them instead of acting as whoever typed the request. Claude Tag connectors follow the same idea: they authenticate the agent, not a person. Several behaviors line up with this arrangement.

**Uniform access.** An organization admin sets the connections for a channel, and Claude acts with those connections there. Two colleagues in one channel therefore work with identical access, and the work that results is attributed to the agent's own accounts. This makes channels the right place for shared work the team should see.

**Work without a person at the keyboard.** A task can run on a schedule (a routine), follow a pull request and act when it changes, or keep going across many turns in one thread. The channel's access applies equally to a task that a person started and one that a schedule started.

**A narrow exception for personal access.** Claude can use a person's personal connectors in a channel. It does so for that person's own tasks, and not until the person allows it.

**Memory has two scopes.** Claude keeps notes for each channel. It also saves workspace notes from public channels, and those are read in every channel in the workspace. Reach into external systems is thus set channel by channel, while workspace notes from public channels travel across the whole workspace.